A developer of a product-description writer for online shops hard-coded a warm-up schedule after measuring how quickly traffic could rise on one Claude model. After moving to another model, the schedule triggers 429 errors on the Claude API.

The schedule was tracking a ramp limit, the cap on how fast an organization's token usage on a model can grow. Two values shape it. The step is how far usage can go above the recent per-minute peak each minute, and the starting amount is the level below which the limit never drops. Both differ from model to model, and both can change, so fixed constants are unreliable.

The better guide is the error itself. Its message usually gives the current ramp limit, the step, and the rate limit. Logging that message lets the developer retune the schedule, allowing for cases where the values are absent.